An event organizer came home from a trade show with a supplier's business card. The email address is handwritten, and the checking tool she tried only returned the label "catch-all," meaning the domain accepts mail for any address. She wants a check on this one address, with no prospect search.

Email Validation, a feature of the Enrichley plugin for Claude, can be used on its own to check existing email addresses. According to Enrichley, that includes catch-alls that other tools leave labeled "catch-all".

The billing differs from Enrichley's paid search and enrichment runs, where the user reviews the quantity and maximum credits and confirms first. Standalone single-email validation costs 1 credit per check, without a separate quote or confirmation. The organizer should therefore expect the charge without being asked to approve it separately.